# Getting Started with the Anthropic SDK for TypeScript Through Its Public API

The Anthropic SDK for TypeScript gives server-side TypeScript and JavaScript applications access to the Claude API. It is published on npm as `@anthropic-ai/sdk`, and its code lives in the GitHub repository anthropics/anthropic-sdk-typescript.

**Step 1: Install the package.**

```sh
npm install @anthropic-ai/sdk
```

**Step 2: Create a client and send a message.** The client's API key defaults to the `ANTHROPIC_API_KEY` environment variable, so the `apiKey` option shown here can be omitted.

```js
import Anthropic from '@anthropic-ai/sdk';

const client = new Anthropic({
  apiKey: process.env['ANTHROPIC_API_KEY'], // This is the default and can be omitted
});

const message = await client.messages.create({
  max_tokens: 1024,
  messages: [{ role: 'user', content: 'Hello, Claude' }],
  model: 'claude-opus-5-6',
});

console.log(message.content);
```

**Step 3: Leave `src/internal` alone.** Anyone browsing the repository will come across a directory named `src/internal`. Its README contains a single warning: "The modules in this directory are not part of this package's public API and will change between releases." An application that relies on one of those modules is depending on code that Anthropic says will change from one release to another. The example above avoids that dependency, because its only import is `Anthropic`, taken from the package name `@anthropic-ai/sdk` itself.

**Step 4: Use the documentation for further features.** Full documentation for the SDK is at platform.claude.com/docs/en/api/sdks/typescript.